The owner of a coffee roastery with cafés, wholesale accounts and a small web shop asks how her online ads paid off. The answer comes back at almost two hundred times her spend, and she wonders whether to believe it.

The chain-seams guide in Anthropic's Small Business plugin works through this case. Handing a figure from one step to the next so that "both halves steer by one number" is right when both steps measure the same thing and catastrophic when they do not. In its example, Q2 2026 revenue is USD 971,794 in the QuickBooks P&L for the whole company and USD 23,653 in Shopify, or 2.4% of the business. Given the QuickBooks total, a growth skill credits the ads with revenue they could not have produced. A campaign returning a real 4.7× reports 194×, a fictional number the owner then uses to set next quarter's budget.